A climbing-gym membership bot lists nine skills and six tool files one by one, and its developer wants wildcards. Her doubt is whether a wildcard will choke on the README inside `skills/`.

Agent files for `ant apply` accept globs, with behavior that depends on the field:

```yaml
tools:
  - ./tools/*.json
skills:
  - ../skills/*
```

Under `skills`, the glob references every skill it matches and skips anything else, so the README is harmless. Under `tools`, a path or glob names YAML or JSON files rather than resources, and `ant apply` inserts their contents into the list at that position. Those files belong in a subdirectory such as `agents/tools/`.

One rule applies to both fields: a path or glob that matches nothing is an error. Emptying `agents/tools/` while keeping the glob line therefore makes the apply fail.